Dreams, the Claude Managed Agents feature that lets Claude review past sessions to curate an agent's memory and surface new insights, have research preview status on the Claude API. Access is requested through the form at https://claude.com/form/claude-managed-agents. Two beta headers apply to the feature: `managed-agents-2026-04-01` and `dreaming-2026-04-21`.